**Show me an agent file with built-in tools, my own tools and all my skills**

*No web access for this agent, please. I learn best from a full example.*

This `ant apply` agent file (for the `ant` CLI) does all three:

```markdown
---
name: Code reviewer
model: claude-opus-5-6
tools:
  - type: agent_toolset_20260401
    configs:
      - name: web_search
        enabled: false
      - name: web_fetch
        enabled: false
  - ./tools/*.json
skills:
  - ../skills/*
---

You review pull requests for correctness, security, and readability.
```

Saved as `agents/reviewer.md`, it holds an inline toolset entry with `web_search` and `web_fetch` disabled, followed by a glob that inserts the tools from JSON files in `agents/tools/`. The `../skills/*` glob references every skill under `skills/` and passes over anything else it matches, such as a README. Make sure both globs find something, because `ant apply` reports an error for a path or glob that matches nothing.